For a test of how her chess-coaching app rebuilds chat history, a developer needs recordings in which Claude Fable 5.2 actually reasons. Her first idea is a special test prompt and a trimmed tool list.

That would test something other than her app. Preserved thinking verifies replayed `thinking` blocks against the `system` prompt, `tools` and earlier messages, so the capture should mirror real requests. For a capture made specifically to test the harness, there are two ways to get thinking into the assistant turns. One is driving the conversations with tasks that need reasoning, such as analyzing a tricky endgame. The other is capturing with `output_config.effort` raised, which means `"max"` on Claude Fable 5.2:

```json
{"output_config": {"effort": "max"}}
```

Everything else in each request stays exactly as production sends it.